`get_runbook` is one of four tools in the Convex connector for Claude. It reads the Convex runbook and can retrieve it in two ways: as the complete setup guide, or as one specific section of that guide. The result is reference text drawn from official Convex guidance for full-stack JavaScript and TypeScript applications.